For a command-line tool that should show Claude's words while they are still streaming, only some events matter: content block deltas (incremental updates to a content block) that carry text. In the Claude API C# SDK, the loop over `client.Messages.CreateStreaming(parameters)` filters for them on every `RawMessageStreamEvent` and writes `text.Text` to the console. The filter chains `TryPickContentBlockDelta` with `TryPickText`.

```csharp
await foreach (RawMessageStreamEvent streamEvent in client.Messages.CreateStreaming(parameters))
{
    if (streamEvent.TryPickContentBlockDelta(out var delta) && delta.Delta.TryPickText(out var text))
    {
        Console.Write(text.Text);
    }
}
```